**Narrowing an authorization server connection after setup**

Restricting which paths Claude can call with your access token is still possible after an authorization server has been connected to Claude Tag. The restriction can't widen an earlier one: where **Allowed API paths** were entered during setup, they remain the outer boundary, and an asterisk is treated as the literal character `*` and not as a pattern. To make the change, open the connection's **Edit connection** dialog and set **Path prefixes**.